**Q: I've seen three different `mcp-client-...` strings in examples. Are those tool types, and should I always grab the latest?**

They're beta header values, not tool types. The MCP connector is a server tool on the Claude API (it runs on Anthropic's infrastructure), and its `type` is plain `mcp_toolset`, with no date. Most Anthropic-provided tools put a `_YYYYMMDD` version in the type, whereas the MCP connector is versioned through the `anthropic-beta` header.

The three values are:

- `mcp-client-2026-11-21`
- `mcp-client-2026-09-15`
- `mcp-client-2025-11-20`

Don't select by date alone. The connector needs a header value that your platform accepts, so find out which ones apply where you're calling Claude and send one of those.